"What is this thing going to keep track of, and am I stuck with my answers?" asks a legal operations manager partway into setting up a new plugin. The cold-start-interview skill of the corporate-legal plugin, from Anthropic's claude-for-legal repository, answers in an orientation message shown after the user picks quick or full setup. It says the plugin maintains a practice profile (materiality thresholds, consent style, board format), per-deal folders with diligence grids, closing checklists, disclosure schedules, and a compliance calendar. The setup interview learns which areas are live for him and how he runs them, then writes that into a plain-text file that the plugin's skills read from every time. On his second worry the message is direct: "Everything you answer can be changed later."